**The `user_profile_id` path parameter**

`user_profile_id` is the only path parameter of Get User Profile, the beta Claude API endpoint that retrieves a stored user profile. It is a string holding the ID of the profile to get, and such IDs begin with the prefix `uprof_`. The value goes into the URL in place of the placeholder in `/v1/user_profiles/{user_profile_id}`.

```
GET /v1/user_profiles/uprof_011CZkZCu8hGbp5mYRQgUmz9
```